Guessing a method name from the event name goes wrong when streaming with the Claude API C# SDK. A developer who wants to catch the message stop event may type `TryPickMessageStop` on a `RawMessageStreamEvent`, the item type of a stream, and find that no such method is defined. The TryPick names omit the `Message`/`Raw` prefix, as `TryPickStart` and `TryPickDelta` show, so the correct call is `TryPickStop`.